Claude Home Screen widgets on Android come with three additional abilities, as Anthropic described them when it announced the beta on December 14, 2026. Android users can scroll through lists, type directly into a widget, and match a widget to their wallpaper. Anthropic's store orders example on Android showed the first two: the list of orders scrolled, and a typed "What sold best today" got an answer in the widget.